**Q: Where does the Small Business plugin keep my brand colors after onboarding?**

Anthropic's Small Business plugin stores them in the `## Business context` block, the record of your business held in session memory. During `smb-onboard`, the onboarding skill, the resolved brand values go into that block's Brand colors and Logo fields. A Brand font line is added as well, but only when a usable font-family was found on the business's website.

The reason for storing them is reuse. An artifact is the HTML page a skill produces, such as a dashboard or a call sheet, and its colors and fonts come from tokens, which are CSS custom properties. With the values saved in one place, every skill's artifact reads the same tokens without re-deriving them.